**Q: I inherited a financial model with a dozen tabs, a circular reference and #REF! scattered around. Can Claude do more than explain formulas one at a time?**

Claude for Excel, a sidebar in Microsoft Excel, lets you analyze, understand and modify the spreadsheet by talking to Claude. It can explain how formulas and calculation flows run across the tabs of a workbook. For #REF!, #VALUE! and circular references, it traces the error to its source and suggests fixes. When you update assumptions or inputs, it preserves the formula dependencies. Beyond repair work, it creates new spreadsheets, populates existing templates while keeping proper formula structure, and builds pivot tables or charts.